To close out a science lesson plan, Claude needs to know which phase comes last and how to bring its content in. The file `references/science.md`, part of the `k12-lesson-plan-creation` skill in anthropics/k12-teacher-skills on GitHub, answers both questions. The run of phases called the Lesson Sequence ends with the exit ticket, and the entry `from_shared:exit_ticket` goes beneath that phase's header to pull the ticket in.